The Voyado Customer Engagement plugin in the Claude marketplace provides three tools. Its listing gives their names as follows:

- FindDataTool
- RunDataTool
- SuggestImprovementTool

These tools belong to a plugin whose stated purpose is to let users access, analyze and build with their Voyado Customer Engagement data.